**Is there a compression ratio limit on plugin uploads? Mine includes a CSV that's mostly duplicate rows.**

In effect, yes. The content scan in the Claude Enterprise Plugins API refuses a version whose files, taken together, unpack to more than 50 times the size of the archive that Anthropic stores for that version. Anthropic can change this limit.

While content scanning is on, uploading such files returns `400` with a `message` saying that the files are too repetitive. The file responsible is often a log or a data file, so your CSV is a likely suspect if you get that response. Remove it from the upload or shorten it, then upload again.